**Monitoring note: what HTTP status alerts miss in preserved thinking**

An alert built on failed requests looks sufficient for a Claude API service that replays `thinking` blocks. The reasoning goes: set `prefix_mismatch_behavior` to `"error"`, and any loss of earlier thinking shows up as a failure. That covers only one of the two checks on a replayed block.

*What `"error"` covers.* The setting has two modes, `"error"` and `"drop_block"`. In `"error"` mode, edits to earlier conversation content become loud. Those belong to the prefix check, which asks whether the conversation before a block is unchanged.

*What it leaves quiet.* The model check asks whether the current model reads blocks from the model that produced them, and it has no error setting. As of 2026-09-03, a block the current model cannot read is dropped and the request goes through. A change of model therefore never trips a status alert, whichever mode is set.

*An exception worth knowing.* Even an edit is not guaranteed to fail. As of 2026-09-03, a request that downgrades the model and also edits the history returns 200, in `"error"` mode as well as `"drop_block"` mode.

*What to watch instead.* Log the `model` of each turn. For a downgrade from Claude Fable 5.1 to Claude Opus 5 or Claude Fable 5, the API reports each dropped block when the beta header is on:

```
{"type": "thinking_dropped", "reason": "model_binding_mismatch", "path": ...}
```

Counting these entries measures lost reasoning where status codes cannot.

*Scope.* The behavior was observed on the Claude API in both modes with four models: `claude-opus-5`, `claude-opus-5-5`, `claude-fable-5` and `claude-fable-5-1`. The Preserved thinking page states the current rule.